Where compaction happens determines whether earlier reasoning survives on preserved-thinking models such as Claude Fable 5.2. The Claude API compares the conversation as the client sent it, so its own threshold compaction and context editing never count as edits, while client-side compaction does. The check on `thinking` blocks also honours another server-side shape, compaction on demand. That feature is in beta under the name `compact-2026-09-04`.